Padding, the extra area the Claude API adds to an image after resizing it, never touches the top or left side. It goes on the bottom and right edges only, which leaves the origin `(0, 0)` at the image's top-left corner. Mapping a returned coordinate back to the original therefore needs just a linear rescale on each axis. Use the resized dimensions as the divisor, not the padded ones.